**Troubleshooting: legal summaries on Claude Haiku 5.5 cost more than budgeted**

*Symptom.* You budgeted a contract summarization job on Claude Haiku 5.5 at $0.10 USD per million input tokens and $0.50 USD per million output tokens, and the actual cost is higher.

*Check prompt length first.* Those rates hold only for prompts of 100,000 tokens or fewer. A longer prompt falls under long-prompt prices, which are $0.50 USD per million input tokens and $2.50 USD per million output tokens. A long agreement can cross that line: Anthropic's sample sublease request used about 105,000 input tokens on Claude Haiku 5.5, as it did on Claude Opus 5.5, at around 2.8 characters per token. To learn which prices a given document triggers, run token counting, the Claude Platform feature that measures a prompt's size in tokens, and specify the `claude-haiku-5-5` model.

*Check your output assumption next.* Anthropic's figure of 3,100 output tokens per sublease summary on Claude Haiku 5.5 counts thinking as part of the output. The matching figure for Claude Opus 5.5, 6,200 tokens, does too. A budget based only on the length of the summary text leaves thinking out.

*Allow for variation.* Output length changes between documents and even between runs, so no published estimate is guaranteed to match your bill.

*Fix.* Rebuild the budget from your own data. Summarize a handful of your documents, price each response's token counts at the model's rates, take the average, and multiply it by the number of documents in the job.